Every time a couple changes the guest count in a wedding-planning app, the backend forwards the change as an event to a Managed Agents session. The developer has been printing a log line before and after each send and matching the pairs by hand to learn which sends were slow.

Those log pairs duplicate what OpenTelemetry tracing in the Anthropic SDK already does. With Managed Agents, the SDK traces the requests that the application's own code sends, and events sent to a session are among them. Each request becomes a span, a timed record that can nest inside the app's existing traces when the SDK is called from within one of the app's spans.

Setup means installing the latest SDK and registering a tracer provider before the first call. The agent's work inside the session, such as its model requests, belongs to a separate feature, API tracing.